**Moving Claude Code's automatic compaction earlier or later**

Claude Code summarizes a conversation on its own once the context window fills to around a certain level, and that level is adjustable. You might want the summary to arrive sooner, or you might want the session to accumulate more context before it happens. In both cases you supply a number of tokens, for example `500k`, to the command that controls this point, `/autocompact`:

```
/autocompact 500k
```